**Logging a channel's "effective config" from the update response**

*Q: After each Claude Tag channel update I log the returned settings as the full picture of how Claude behaves in that Slack channel. A teammate says that's misleading. Who's right?*

Your teammate is. When you update a Slack channel with the Claude Tag API (beta, Claude Enterprise organizations only), the response is the channel with the settings that it stores itself. Settings that it inherits, either from its Slack workspace or from the organization's Slack defaults set in claude.ai, are not included.

Suppose the workspace sets a model and the channel doesn't. Claude follows the workspace's value in that channel, but the update response won't show it. Label your log as the channel's stored settings rather than its complete behavior.